**Claude finished my reserve review and I have follow-ups: benchmarks, a tail sensitivity, a disclosure. Can I ask them all in one place?**

Claude Academy's reserve review workflow sends each one to a different tool.

Ask the benchmark question in the conversation where you ran the review, for example whether your 12-24 and 24-36 link ratios are in line with the industry benchmarks NAIC published last quarter.

Run the sensitivity in Claude for Excel, once the workbook is clean:

```text
rebuild the tail sensitivity — show ultimate at tail factors of 1.010, 1.015, 1.020, 1.025, hold everything else constant
```

Draft the methodology change disclosure in Claude for Word, once the reserves are locked. The example request there mentions the updated tail factor and one accident year added to the LDF selection window.